# Worked example: will Claude Code emit this `terminalSequence`?

`terminalSequence` is a Claude Code hook JSON field holding an escape sequence that Claude Code writes to the terminal for the hook. The baseline is this Bash `Notification` hook:

```bash
#!/bin/bash
input=$(cat)
title="Claude Code"
body=$(jq -r '.message // "Needs your attention"' <<<"$input")
seq=$(printf '\033]777;notify;%s;%s\007' "$title" "$body")
jq -nc --arg seq "$seq" '{terminalSequence: $seq}'
```

**Interactive session in Ghostty or Warp, interface open.** A desktop notification fires. These terminals read OSC `777`, and the field works on `Notification` (and `StopFailure`) although those events discard `systemMessage` and `continue`. A message containing quotes, backslashes, or newlines is handled, because `jq -nc --arg` escapes them. Under tmux or GNU screen, complete their setup beforehand.

**Run with `-p`, or through the Agent SDK.** The field is ignored.

**Hook set to `async` or `asyncRewake`.** It doesn't work, because background hooks can't use the field.

**A CSI color code added to the string.** The field is ignored. The allowlist is OSC `0`, `1`, and `2` for window and icon titles; OSC `9` for iTerm2, ConEmu, Windows Terminal, and WezTerm notifications, with `9;4` taskbar progress; OSC `99` for Kitty; OSC `777` for urxvt, Ghostty, and Warp; and bare BEL. CSI cursor and color sequences, OSC palette sequences, OSC 8 hyperlinks, OSC 52 clipboard writes, and OSC 1337 are all rejected.

**The BEL terminator replaced with ST.** This is accepted, since either may end a sequence.

**Moved to a `WorktreeCreate` command hook.** This can't work: Claude Code takes that hook's stdout as the worktree path, which rules out JSON. An HTTP `WorktreeCreate` hook does return JSON and may include the field.